In a manual-credentials Anthropic MCP tunnel, the cloudflared agent needs a local target: the `--url http://localhost:8080` flag points it at the proxy, and `network_mode: "service:mcp-proxy"` lets it share the network namespace of mcp-proxy, Anthropic's proxy container. Both belong in the cloudflared Compose service, applied with `docker compose up -d`. When cloudflared lacks that target, callers get HTTP 500 and cloudflared logs `No ingress rules were defined`, a case listed in the `/create-docker-mcp-tunnel` troubleshooting table.